In a puzzle-game studio's level generator, each helper agent designs one level. The developer wrote "ask the senior model when stuck" into every helper's instructions, and no helper has ever done so. He also notices that the senior model is missing when the main agent lists its helpers.

Both observations match how Claude Managed Agents (beta) treats an advisor, the model enabled through the `advisor` setting of the `multiagent` block. Only the session's primary thread can consult it, and subagents have no access.

The advisor is also not a subagent. The agent's `list_agents` tool does not show it, and `send_to_agent`, which sends a subagent a follow-up message, cannot reach it.

He moves the instruction into the main agent's system prompt and tells helpers to report what blocked them. The primary thread can then consult the advisor and follow up with the subagent. Amazon Bedrock does not offer advisor models.